# How to start and end an incognito chat in Claude

Incognito chats are temporary Claude conversations that stay out of your chat history and out of Claude's memory. These steps take you through one from start to finish.

**Before you begin.** Make sure that you are not inside a project. Incognito mode is currently available only for chats outside of projects, and the control that enables it does not appear when you start a chat within one.

1. Start a new chat with Claude outside of a project.
2. Find the ghost icon in the upper right corner of the screen and click it to enable incognito mode.
3. Check the interface. A black border and an "Incognito chat" label in the upper left corner confirm that the mode is on.
4. Hold your conversation. Claude can still access your profile information here, such as custom styles and personal preferences.
5. Save anything important from the conversation before you end the session.
6. Click the "x" in the upper right corner to close the incognito chat.

Step 5 comes before step 6 for a reason: a closed incognito chat cannot be reopened. This holds even when you close it by accident, so a draft, a list, or an answer that you want to keep has to be saved while the chat is still open.

If you want a single chat inside a project to skip memory, the ghost icon won't be there to click. Turn off "Memory" in the "+" menu before you send your first message in that chat.